**A pairing session: the "duplicate" tool result (async tools, Claude Messages API)**

Two developers were reading a saved conversation from a coding agent. The agent uses async tools, the Messages API feature that lets an application answer a slow custom tool call at once and send the outcome later. It works on Claude Opus 4.8 and newer models and needs no beta header of its own.

**Mara:** The ID `toolu_01` is answered twice. Is our loop appending results by accident?

```json
{ "type": "tool_result", "tool_use_id": "toolu_01", "content": "Started job 12. The tests are still running.", "status": "running" }
```

```json
{ "type": "tool_result", "tool_use_id": "toolu_01", "content": "227 passed, 1 failed: test_login" }
```

**Jonas:** No, both belong there. The first block sits in the `user` message directly after the call, and the second arrives in a later `user` message. Look at `status`.

**Mara:** Only the first one has it.

**Jonas:** That field settles whether the call stays open. A block with `status: "running"` is a running result, and the call continues. Every other `tool_result` block is a final result, and the call is over.

**Mara:** So to close the call, I reuse the original `tool_use_id` and leave out `status: "running"`.

**Jonas:** Right, as the second block does.

**Mara:** Should I delete the running block once the outcome is in?

**Jonas:** It stays in `messages`. Sending the final result adds a block to the history, so one ID ends up with two results.

**Mara:** And at what moment does the call stop counting as running? When our test job exits?

**Jonas:** When the final result is in `messages`. The API reads a call's state only from the conversation, so a job that has finished on our server is still a running call until we add that block.